Priya, a backend developer, wrote a small helper to review pull requests. When she asks Claude Code to use it, nothing starts and this appears:

```text
Agent 'code-reviewer' would be spawned with zero tools — refusing. Its tools list resolved to nothing: unrecognized [Grpe]. Fix the agent's tools frontmatter or pass a different subagent_type.
```

Her helper is a Claude Code subagent, and the `tools` list in its frontmatter names the tools it may call. Claude Code shows this error when every entry in that list fails to match a usable tool. A subagent with no tools couldn't act, so Claude Code declines to launch it. The message offers two ways forward: repair the agent's `tools` frontmatter, or pass a different `subagent_type`. Priya's only entry is a typo, so she changes `Grpe` to `Grep`.